Last week a tea shop sold three times its usual amount of one green tea. Amara, the manager, cannot tell whether customers have discovered it or one buyer cleared the shelf.

The inventory-planner skill in Anthropic's Small Business plugin has Claude compute two sales velocities for every item. The 7-day velocity is units per day over the last week and catches what is happening now. The 28-day velocity is units per day over four weeks and serves as the stable baseline.

Both matter, and the skill treats disagreement between them as information. An item selling three times its 28-day rate this week is either trending or had one bulk order, and those two cases need different responses. The skill's file `reference/velocity_and_reorder.md` covers how to tell them apart.